Someone who wants a quieter Claude Code terminal can disable spinner tips, the busy mark in the tab title, `/radio` and the terminal progress bar, which tracks the tab's busy status. The November 30, 2026 release, version 2.1.333, made each of these a built-in plugin, and it made the spinner and turn-end words a built-in mod. All of them are turned off from `/plugin`.